**Q: I work in a business team, not engineering. How did Claude change the way non-technical people at Capitec get their ideas built?**

They now arrive with something that works. In Anthropic's case study, Capitec Group CIO Andrew Baker said, "Half the problem of an organization is context transfer." A head of marketing used to describe an idea in a meeting, and engineers built something that was never quite right. Now marketing brings a prototype built in five hours with Claude, and Baker can see exactly what they mean. HR presented its idea for performance insights as a working heat map rather than a requirements document. Baker summed up the South African bank's approach: "We now lead with AI-driven prototypes instead of complex business requirements documents."